**Why a C# Bedrock call to Claude shows no region in code**

The region for a C# request to Claude on Amazon Bedrock (`bedrock-runtime`) comes from the `AWS_REGION` environment variable when default credentials are used. For a `us.` model ID, which selects the US regional endpoint, that variable needs a covered region such as `us-west-2`. The program throws when no credentials are found, and otherwise builds an `AnthropicBedrockClient`:

```csharp
using Anthropic.Bedrock;
using Anthropic.Models.Messages;

AnthropicBedrockClient client = new(
    await AnthropicBedrockCredentialsHelper.FromEnv()
    ?? throw new InvalidOperationException("AWS credentials not configured.")
);

var response = await client.Messages.Create(new MessageCreateParams
{
    Model = "us.anthropic.claude-opus-4-6-v1",
    MaxTokens = 256,
    Messages = [new() { Role = Role.User, Content = "List two prime numbers." }],
});
```

Keep the SDK pinned to a version before API version `2026-10-21` for Claude Opus 4.6, since Bedrock can answer that version with a 400 error on models numbered 4.6 or lower.